Get Plugin Marketplace is a Claude API endpoint, `GET /v1/organizations/plugin_marketplaces/{marketplace_id}`, that looks up a single plugin marketplace. The caller puts the marketplace's ID in the path, and the response is a `PluginMarketplace` object for that marketplace. The endpoint belongs to the Plugins API, so only Claude Enterprise organizations can call it. Claude Platform (Claude Console) organizations and organizations with HIPAA readiness enabled are excluded.